An agent needs one trustworthy PIN to enter a customer's Zoom CoBrowse SDK session, but an integration can end up holding two: one from its backend record and one from the SDK. The troubleshooting guide of the Zoom plugin's cobrowse-sdk skill settles which counts. The authoritative support PIN for agent entry is the one that arrives through the following event:

```js
session.on("pincode_updated")
```